**Lower effort and advisor call frequency**

Effort is a setting whose level can change how the beta advisor tool (`advisor_20260301`) gets used in the Claude Messages API. At lower effort, the executor model, which does the task and decides when to ask for help, can call the advisor model less often. Measure the effect directly: run several effort levels on your own models and your own workload, and run each level once with the advisor tool and once without it.